**Adding teammates to a Claude Console organization**

To bring new teammates into a Claude Console organization, follow these steps with an organization Admin account, since no other role can send invitations:

1. Log in as an Admin.
2. Open platform.claude.com/settings/members, the Members page.
3. In the page's upper right corner, click "+ Invite."
4. Type the teammates' email addresses into the text box.
5. Pick a role for the new users from the drop-down.
6. Click "Send Invites."

The sequence covers the overall organization, and a specific Console Workspace has its own instructions.